**Where `map_query_to_reference` stores the latent representation**

`map_query_to_reference`, from the scArches (single-cell architecture surgery) guide in the scvi-tools skill of Anthropic's bio-research plugin, picks its `obsm` key according to the model type. An scANVI reference puts the query's latent representation in `obsm["X_scANVI"]`, and an scVI reference puts it in `obsm["X_scVI"]`. The function later computes neighbors on that representation, followed by a UMAP.

```python
rep_key = "X_scANVI" if model_type == "scanvi" else "X_scVI"
adata_query.obsm[rep_key] = query_model.get_latent_representation()

sc.pp.neighbors(adata_query, use_rep=rep_key)
sc.tl.umap(adata_query)
```